**Q: As someone who has built plenty of gateways, I'd have standardized one event delivery mode in MCP and let proxies translate to the others. Was that considered?**

It was considered and rejected. SEP-3415, the Model Context Protocol (MCP) Events extension proposal created 2026-10-05, weighed defining one mode and letting proxies synthesize the rest. The problem is what such a proxy has to be: an always-on, trusted intermediary that holds cursors (the opaque resume positions for subscriptions) and webhook secrets. Every deployment that doesn't fit the chosen mode would be forced to run one, and the proposal judges that to be most deployments. The extension therefore defines poll, push and webhook natively. The decision may be revisited if real deployments converge on a subset of the modes.